Explanatory text ahead of the JSON can be nearly eliminated from Claude Sonnet 5.5 replies even where the Claude API's structured outputs feature can't be used and the prompt alone asks for JSON. The steps the model would have written out in its reply happen in thinking, which is why the overall output token count is about what `high` effort produces. JSON-only replies are very likely but not guaranteed. The configuration is `xhigh` effort together with adaptive thinking.